**`telemetry.forward_to` in the Claude apps gateway**

`telemetry.forward_to` lists the destinations to which a Claude apps gateway relays the telemetry exports it receives. Claude Code sessions signed in through `/login` send their OpenTelemetry Protocol (OTLP/HTTP) exports to the gateway, not to a locally set `OTEL_EXPORTER_OTLP_ENDPOINT`, unless a policy names the organization's collector as the endpoint. If a signal has no destination configured, the gateway accepts the export and discards it.